# What Claude for Legal's review agents measure against

Review agents in Anthropic's Claude for Legal repository differ in their input and in the standard they apply. This comparison covers four plugins: `commercial-legal`, `corporate-legal`, `employment-legal` and `product-legal`. The first part of each command is the plugin's name.

| Agent | Command | Input | Standard or output |
|---|---|---|---|
| Vendor Agreement Reviewer | `/commercial-legal:review` | Vendor master services agreement (MSA) | Team playbook; redline memo |
| NDA Triager | `/commercial-legal:review` | Inbound NDAs | GREEN, YELLOW or RED |
| Tabular Diligence Review | `/corporate-legal:tabular-review` | Data room | One row per document, every cell cited |
| Issue Extractor | `/corporate-legal:diligence-issue-extraction` | Virtual data room (VDR) documents | House categories, materiality thresholds |
| Termination Reviewer | `/employment-legal:termination-review` | Proposed termination | Jurisdiction-specific risk flags |
| Hire Reviewer | `/employment-legal:hiring-review` | Offer letters, restrictive covenants | Jurisdiction check |
| Worker Classification Screener | `/employment-legal:worker-classification` | Proposed engagement | Controlling state test |
| Launch Reviewer | `/product-legal:launch-review` | Product launch | Team's risk calibration |
| Marketing Claims Checker | `/product-legal:marketing-claims-review` | Marketing copy | Flags for substantiation, reframing or cutting |

The Vendor Agreement Reviewer, Issue Extractor and Launch Reviewer apply standards that the team supplies: its playbook, its house categories and its risk calibration. The three employment reviewers turn on jurisdiction. The two commercial agents share a single command, and the NDA Triager's color sorting exists so that only hard NDAs reach a lawyer. All results are drafts for attorney review.